**Two files, two jobs: `investigation-add` compared with `internal-investigation`**

In the Employment Counsel plugin (employment-legal) of Anthropic's anthropics/claude-for-legal GitHub repository, adding data to an investigation involves two skills that divide the work.

**`investigation-add` is the command.** Invoked as `/employment-legal:investigation-add`, it adds documents, interview notes or observations to an open investigation log. Its file holds a description, four numbered instructions and two usage examples. It sets the order of loading: Claude is told to read the plugin configuration first, from this path:

```
~/.claude/plugins/config/claude-for-legal/employment-legal/CLAUDE.md
```

Only after that does the second instruction come, which is to load `internal-investigation` and run Mode 2 (Add data).

**`internal-investigation` is the reference.** The detailed method lives in this reference skill, and `investigation-add` names four things found there:

- the needle-finding process
- the log entry format
- the surface-ratio rules
- sources-checklist tracking

**How they connect.** The `investigation-add` skill ends with a note saying to load the reference skill "before doing substantive work." The dependence is visible in its own instructions. It tells Claude to show a surface ratio after processing, yet the rules for that ratio are in `internal-investigation`. It also refers to a sources checklist, whose tracking is described in the reference skill.

**Where to look.** A reader who wants to know how to invoke the command or which file loads first should open `investigation-add`. A reader who wants to know how a log entry is laid out or how significant items are found should open `internal-investigation`.